**Q: Can a hook tell auto mode's permission classifier something about a tool result? I was thinking of pasting the whole output in.**

A hook can send a note, but don't paste the output. In the TypeScript Agent SDK, a `PostToolUse` hook returns `classifierContext`, a short note about that tool call's result for the auto mode permission classifier. Three rules apply:

- The cap is 2000 characters, and all hooks responding to the same call share it.
- Only synchronous hook responses have the field honored.
- Untrusted tool output should never be copied into it.

Write your own brief summary:

```typescript
return {
  hookSpecificOutput: {
    hookEventName: "PostToolUse",
    classifierContext: "The test run finished with no failures.",
  },
};
```